After a hectic wedding season, a photographer named Amara wants to know whether all the work left her with any profit. She keeps her accounts in FreshBooks and would prefer not to set up reports to find out.

According to its listing in the Claude marketplace, the FreshBooks connector for Claude handles this kind of question on demand. Amara can ask Claude how profitable her business was last month, last quarter or all year. The listing says the reply is a clear breakdown of three things: revenue, expenses and profit. It also says there are "no reports to run, no dashboards to dig through." In practice she would type a plain question, such as "How profitable was my business last quarter?", and the answer would be pulled from her FreshBooks account.